**Sixty seconds of clock skew for Claude Tag tokens**

Up to 60 seconds is the tolerance a verifier gives for clock differences when deciding whether a Claude Tag identity token is still current. The token, a JWT sent through Federated agent access, records its end time in `exp`, set 10 minutes after it was issued. Within that skew allowance, `exp` must still be ahead of the present moment, or the token is refused. This test is the expiry check.